**Q: My decider allowed a request, yet the client got a 403 with `X-Deny-Reason: plaintext_header_set`. What happened?**

The allow verdict set headers on a plain-HTTP request, meaning one not read inside a TLS-terminated tunnel. Anthropic Sandbox Runtime's `srt-proxy` refuses that combination: the client gets the 403 and nothing is sent upstream. The rule ensures that a credential never travels in cleartext and that a request never goes out without a header its allow relied on. There are two ways past it. The decider, the process issuing verdicts, can allow such a request without setting headers, or the host can start the proxy with `--plaintext-header-set`, which is off by default.